"Set fallback on the request" is a best practice for handling Claude classifier refusals, the responses returned when a safety classifier declines a request. Fallback sends that request to another model. The practice warns against controlling it through a shared flag or a cached setting, because such a value can drift. When it drifts, a request ends up with no fallback, and no error reports the problem.